**Zoom Video Management channel scopes**

The channel endpoints of Zoom Video Management have granular OAuth scopes for creating, reading, listing, updating and deleting. According to the oauth skill reference in the partner-built Zoom plugin (anthropics/knowledge-work-plugins), they map as shown below, and each scope is also listed with an `:admin` suffix, for example `video_mgmt:delete:channel:admin`.

```
Create a channel      video_mgmt:write:channel
Get channel details   video_mgmt:read:channel
List channels         video_mgmt:read:list_channels
Update channel        video_mgmt:update:channel
Delete channel        video_mgmt:delete:channel
```